An ETL pipeline at a publishing house crashes while loading activity records into a warehouse table whose organization column is marked required. The rejected rows are all `compliance_api_accessed` activities produced by a job that checks security controls across the company's linked Claude Enterprise organizations.

That job calls the Compliance API Security posture endpoint, `GET /v1/compliance/organizations/{organization_id}/security_posture`, using a Compliance Access Key for the parent organization, the kind of key that can name any linked organization. In the activity that such a request records, `organization_uuid` is `null`. The empty value is expected behavior for a parent-organization key, and the rows are valid.

The developer makes the warehouse column for `organization_uuid` nullable. Where the pipeline needs to know which organization the request read, it takes that from the activity's `url` field, which names the organization.